In Anthropic's claude-for-legal repository, the aia-generation skill, which drafts AI impact assessments for the ai-governance-legal plugin, lists "AI hallucination" as an example of a bad risk entry. Its reason is that the phrase "Applies to every LLM; says nothing." The skill pairs it with an illustrative rewrite: "Model may generate plausible but incorrect legal citations — support agents have no current verification step before sending to customers". The rewrite names both the kind of error and the missing check.